**`vault_ids` on `POST /v1/sessions`**

`vault_ids` is an optional array of strings on Create Session, the beta Claude API endpoint for Managed Agents. Each string is the ID of a vault, which holds stored credentials. The agent can use the credentials in the listed vaults during the session. The request carries vault IDs in this field, as in this example with placeholder values:

```json
{
  "agent": "AGENT_ID",
  "environment_id": "ENVIRONMENT_ID",
  "vault_ids": ["VAULT_ID"]
}
```